An open-source maintainer named Jonas attaches a packed npm tarball of his Claude Code plugin to each GitHub release. He pasted the download link into his marketplace entry as the npm package, and users report that the install is rejected.

In `marketplace.json`, an `npm` plugin source can take an `https` tarball link as its `package`, but not from every host. Claude Code refuses tarball links on github.com, gist.github.com, gitlab.com, bitbucket.org, and git.sr.ht, and the refusal applies even when the link is a GitHub release download. The one exception is a GitLab npm registry link under `gitlab.com/api/v4/`. The check runs before anything is fetched, and the failure message names the value and the reason.

Jonas has two ways forward. He can publish to a registry and set `package` to the registry package name, or he can list the repository itself with a `github` plugin source, whose `repo` field takes `owner/repo`.